An e-commerce team sees its AWS account marked Linked in Anthropic's Verification Portal and tells colleagues that the Cyber Verification Program is now available for the storefront's security testing. The company never requested that program.

On Claude Platform, linking a cloud account proves that you administer it, and a link is not an approval. The organization still needs approval for each Anthropic program, and some programs also have access levels that are turned on for each account. This team has to request the program in the portal and be approved.

The reverse case matters when choosing what to link. Programs that the organization is already approved for can apply once an account is linked. A company with many AWS accounts, Google Cloud projects, or Azure subscriptions should link only those that should have its programs.